**Get, Update and Archive Service Account (Claude API, beta)**

Get Service Account, Update Service Account and Archive Service Account each address one service account by its `service_account_id`. The Claude API beta reference gives these routes, in that order:

```
GET  /v1/organizations/service_accounts/{service_account_id}
POST /v1/organizations/service_accounts/{service_account_id}
POST /v1/organizations/service_accounts/{service_account_id}/archive
```

Every one of the three requires an OAuth access token with the `org:admin` scope. Admin API keys are not accepted.